The Post-Build Event in the Visual Studio template of the Zoom plugin's Meeting SDK Windows reference consists of two `xcopy` commands, entered in its Command Line field. The first copies everything in the SDK's `bin` folder, which brings over all the SDK DLLs. The second copies the project's config.json. Both write to `$(OutDir)`, the output directory.

```cmd
xcopy /Y /D "$(SolutionDir)SDK\$(PlatformTarget)\bin\*.*" "$(OutDir)"
xcopy /Y /D "$(ProjectDir)config.json" "$(OutDir)"
```